**Q: Claude Code is partway through a long turn and I just enabled `/fast`. When does the speedup start?**

That depends on how the turn began. If it started at standard speed, fast mode (up to 2.5x faster on supported models, at a higher cost per token) begins with your next turn. If the turn started in fast mode and you switched it off and then back on, that same turn returns to fast mode from its next request.

Model changes follow their own timing. When enabling fast mode also makes Claude Code switch your model, for example to Opus 5.5 on the Anthropic API, the new model is used from the next request in the running turn.